An office manager at a small veterinary clinic, Rosa, learned that the Claude Desktop application sends crash reports and product analytics to Anthropic by default. She understood that this telemetry has no prompt or response content, but she still wanted to read, in Anthropic's own words, what happens to information once Anthropic has it.

The document for that question is Anthropic's Privacy Policy, at https://www.anthropic.com/legal/privacy. It describes how Anthropic handles the data it receives. It is the place to look whether the data is Claude Desktop's default telemetry or, for an organization running Claude Desktop on third-party (3P) mode from the Enterprise Admin Console with usage analytics turned on, the session, token and estimated-cost counts that users' apps report.